**Neighboring regions that behave differently on Claude in Amazon Bedrock**

Two AWS regions that sit close together can offer different routing for the Messages API on Claude in Amazon Bedrock (the `bedrock-mantle` endpoint). An inference profile (US, EU, JP, or AU) spreads requests over several regions inside one geography. "In-region only" marks a region that supports direct single-region routing without a profile. Every region below also lists Global. Claude Managed Agents has its own list of 14 regions, against 27 for the Messages API.

**Tokyo and Osaka.** Both `ap-northeast-1` and `ap-northeast-3` list the JP profile. Tokyo is also In-region only and has Managed Agents. Osaka has neither.

**Sydney and Melbourne.** Both list AU, and then they split. Melbourne (`ap-southeast-4`) is In-region only but lacks Managed Agents. Sydney (`ap-southeast-2`) has Managed Agents but no In-region only marking. Tokyo and Melbourne are the only Asia Pacific regions with that marking.

**Oregon and N. California.** The US type covers both. Oregon (`us-west-2`) joins `us-east-1` and `us-east-2` as In-region only, and all three have Managed Agents. N. California (`us-west-1`) has neither.

**Canada Central and Calgary.** `ca-central-1` lists US, is not In-region only, and has Managed Agents. Calgary (`ca-west-1`) lists Global alone and is absent from the Managed Agents list.

**Ireland and London.** All eight `eu-` regions list EU. Ireland (`eu-west-1`) is In-region only, a marking it shares in Europe with Stockholm (`eu-north-1`) alone. London (`eu-west-2`) is not marked. Ireland and London both have Managed Agents, as do Stockholm and Frankfurt, while Paris (`eu-west-3`) does not.